On a Linux server at a shipping firm, Leila confirmed that user namespaces are allowed, yet her readiness check for containing Claude's shell commands still passes for some logins and fails for others. The failing accounts have one thing in common: they are mapped to more restricted roles on the system.

SELinux is a possible cause. The Claude Desktop Code session sandbox depends on `bubblewrap`, and SELinux can keep `bubblewrap` from starting for a login mapped to a confined SELinux user, such as `user_u` or `staff_u`. This holds even where user namespaces are allowed.

Where SELinux is the cause, Leila doesn't install `socat`, the sandbox's other package. With both packages present, every sandboxed shell command would fail for the users whose `bubblewrap` can't start. Without `socat`, shell commands run unsandboxed unless a setting requires the sandbox.